The block types `server_tool_use` and `mcp_tool_use` gate the no-token retry in fallback credit recovery (Claude Platform beta, `fallback-credit-2026-07-01`). A retry sent without the refusal's credit token would run those tools again, so Python code adds it only when neither type appears in the refused response:

```python
types = {block.type for block in response.content}
if types.isdisjoint({"server_tool_use", "mcp_tool_use"}):
    attempts.append((messages, None))
```

`attempts` is the list of `(messages, token)` retries. If either block is present and the credited retries fail, the 400 error reaches the application, which can show the cost or ask before rerunning the tools.